Raised `max_tokens`, the advisor and fast mode are the three Claude Platform levers whose saving Anthropic lists as none. With the `max_tokens` output cap at 64,000, cost per solved task did not rise; one coding benchmark solved up to 57 points more tasks, and another gained nothing. The advisor, a second model in an advising role, cost about 2.1 times the model alone on a coding benchmark. Fast mode bills twice the standard token prices for up to 2.5x higher output tokens per second, with no quality cost.